Samir, who plans features for a library's e-lending app, has a dozen projects of very different certainty. Some are being coded this week, some are fully scoped but waiting, and a few are hopes with no firm shape. He wants buckets that reflect those differences.

The Now/Next/Later format, as defined by the roadmap-update skill in Anthropic's Product Management plugin, has three. Now covers the current sprint or month and holds committed work that the team is actively building, with high confidence in scope and timeline. Next covers the next 1-3 months and holds planned work that is scoped and prioritized but not yet started, with good confidence in what and less confidence in exactly when. Later covers 3-6+ months and is directional: strategic bets and opportunities the team intends to pursue, with flexible scope and timing.